**Can I run `modernize-transform` before I've installed the new language's tools and sort that out after approving the plan?**

No. Step 0 of the Code Modernization plugin's `modernize-transform` command makes the target-stack toolchain a requirement, checked before any plan is shown. The runtime, package manager and test framework must respond to checks such as:

```
java -version and mvn -v
node -v and npm -v
python3 -V and pytest --version
```

If they don't respond, Claude is told to stop, say what to install, and point you to `/code-modernization:modernize-preflight $system $target_stack`. The command's stated reason is that holding a plan gate (the point where you approve the plan) with a missing toolchain "would only defer the failure an hour".